**Q: If I run Binder Gauntlet on my own target, I figure all the candidate sequences and structures get sent to Claude. True?**

No. The Binder Gauntlet cluster guide (anthropics/life-sciences) says that only what the Claude Code session reads goes to the model: job status, log tails, and the tables and files it opens. The bulk stays on the work volume or the shared filesystem.

The volume itself needs care. It holds the target files, every candidate sequence and model, and the scores, and when the targets are your own the guide treats all of that as confidential material. It advises putting the namespace and its storage where such material may live, and removing the volume when the campaign is archived.